How can downloaded outputs from many Claude Managed Agents (beta) sessions be organized without trusting the names reported for them? Use IDs at both levels: the session ID names the folder and the file ID names the file. A reported filename is untrusted, so it is fit for a log line and unfit for a path. In Python this yields `session_files/<session ID>/<file ID>`, built from `session.id` and `f.id`, where `files` is the result of `client.beta.files.list`.

```python
out_dir = os.path.join("session_files", session.id)
os.makedirs(out_dir, exist_ok=True)

for f in files.data:
    if f.downloadable:
        print(f.filename, "->", os.path.join(out_dir, f.id))
```